**Questions and answers on symptoms and undetailed notes in the icd10-cm-skill**

The icd10-cm-skill is the ICD-10-CM diagnosis-coding skill in Anthropic's Claude for Healthcare plugin. These answers reflect its instructions for outpatient notes.

*A patient came in for low back pain and left without a diagnosis. Is anything coded?*
Yes. When the symptom is the reason the patient came and no diagnosis is established by the end of the visit, the symptom becomes the first-listed diagnosis, here M54.5x. Joint pain, M25.5xx, works the same way. The skill describes this as the only time a symptom is coded.

*The note codes vertigo and also mentions dizziness. Are both listed?*
No. A symptom that accompanies a coded diagnosis is part of that diagnosis and is never coded separately. The skill gives the same treatment to headache with a coded neck injury and fatigue with coded anemia.

*Can an ulcer's severity be estimated when the depth is not staged?*
No. A severity character such as L97.x1x "limited to breakdown of skin" requires the note to stage the depth. Otherwise the code takes unspecified severity, L97.x19.

*What else must not be inferred?*
Besides severity grades, the skill names chronicity, laterality, episode type and diabetes-complication links. If the note does not state them, they are not coded.

*When a note names no subtype, is "other specified" a safe choice?*
It is not. "Other specified" codes (.8, .59) are reserved for a note that names a specific subtype lacking a code of its own. With no subtype documented, the unspecified code is used.